**Q: I've used the lax and strict Claude Code examples before. As I read it, `settings-bash-sandbox.json` leaves `--dangerously-skip-permissions` alone, unlike those two. Have I got that right?**

A: Yes, you have. In the `examples/settings` folder of the anthropics/claude-code repository, `settings-lax.json` and `settings-strict.json` both disable `--dangerously-skip-permissions` and block plugin marketplaces, while `settings-bash-sandbox.json` does neither. The README's table marks two restrictions for the sandbox example: the Bash tool must run inside a sandbox, and user- and project-defined permission `allow` / `ask` / `deny` rules are blocked. All three files are community-maintained snippets that may be unsupported or incorrect, and the README makes you responsible for the correctness of your configuration.